A developer who wants Claude to open, change and create files in a project does not have to describe those operations to the model from scratch. Claude already knows how to ask for them. What remains for the developer is the implementation: functions that actually read and write files when a request arrives. This arrangement, with the JSON schema supplied by Claude and the file handling supplied by the application, is the Text Editor Tool. Its version string depends on the model, with `text_editor_20250728` serving Claude 4 and later and `text_editor_20250124` serving older Claude models.